A team lead preparing a short training session on managing lead routing through Claude wants to show colleagues how to phrase their requests. She is unsure whether a special syntax is involved.

The example prompts for the LeanData MCP, a Claude marketplace plugin connecting Claude to LeanData Orchestration and Scheduling, are ordinary sentences. Its listing gives six:

- "Take Jordan out of rotation while she's on PTO next week."
- "Why did the jane.doe@acme.com lead go to Alex?"
- "Copy West SMB as West Mid-Market and turn on weighting."
- "Remove Sam from every round robin pool he's in."
- "List users with a broken calendar connection."
- "Give me my booking link for the 30-minute intro meeting."

The first five match admin abilities: rotation changes, routing explanations, pool setup, pool membership, and scheduling operations. The last matches what reps can do, which includes getting their booking links.